**Q: My MCP server lives on our internal network and isn't reachable from the internet. Does Anthropic's Terraform provider have anything for that?**

Yes. The Anthropic Terraform provider, installed from the source address `anthropics/anthropic`, includes a data source called `anthropic_beta_tunnel`. It represents an MCP tunnel, which is the mechanism that lets Anthropic reach MCP servers inside a private network. You point the data source at a tunnel by its ID and can then use the tunnel's attributes, such as its `domain`, in your configuration:

```hcl
data "anthropic_beta_tunnel" "internal" {
  tunnel_id = "tnl_..."
}
```

Two caveats apply. Tunnels work only for organizations that Anthropic has enabled, and the provider itself is public beta software, so breaking changes may require updates to your configuration.